A site reliability engineer is planning to retire an old authentication function. First he has to learn where it is implemented and which other systems depend on it, and the code is spread over many internal repositories.

The Glean plugin for Claude includes an agent for this kind of tracing, named codebase-navigator. It navigates internal code repositories to find implementations, understand patterns and trace dependencies across systems, and it does this via Glean code search. Finding implementations answers his first question about where the function lives. Tracing dependencies across systems answers his second, about what relies on it. codebase-navigator is one of six agents in the Glean plugin, which runs on the user's computer.